**Can one Claude API request cache some content for an hour and other content for five minutes?**

Yes. A single request can contain both kinds of `cache_control` breakpoint, subject to an ordering constraint: entries with the longer TTL (time to live) must appear before entries with the shorter one. A 1-hour entry therefore has to come ahead of any 5-minute entries.

This `system` value for the Messages API follows the rule. The second block uses the default 5-minute lifetime:

```json
"system": [
  {
    "type": "text",
    "text": "Long-lived instructions...",
    "cache_control": {"type": "ephemeral", "ttl": "1h"}
  },
  {
    "type": "text",
    "text": "Shorter-lived context...",
    "cache_control": {"type": "ephemeral"}
  }
]
```

Swapping the two blocks would break the constraint.